A product manager for a tax-form walkthrough assistant on Claude Sonnet 5.5 hears that the way it condenses long chats "has to be rebuilt". She asks for evidence first.

Evidence is obtainable, and a rewrite should not be assumed. Under preserved thinking, client-side compaction that keeps recent turns causes the Claude API to reject their `thinking` blocks, but the cost depends on the product. The team runs its eval on the unchanged code with `drop_block` set in the eval runner's configuration, never in production code. It records `input_transformations` per response and joins that to each conversation's score and token usage. The result shows whether conversations that lost reasoning scored worse or used more tokens, and by how much.

That run has a second use: it is the before number when measuring the append-only form of the `compact-2026-09-04` beta (on-demand compaction).